While testing an agent that sorts a birdwatching club's sighting logs, a volunteer developer gets tired of saying yes to every step by hand and wants the trial runs to finish unattended.

Claude Managed Agents (beta) reports waiting calls on the event stream. A `session.status_idle` event whose `stop_reason.type` is `requires_action` lists them in `stop_reason.event_ids`. This Python loop sends an allowing `user.tool_confirmation` for each ID and exits when the turn ends:

```python
with client.beta.sessions.events.stream(session.id) as stream:
    for event in stream:
        if event.type == "session.status_idle" and (stop_reason := event.stop_reason):
            match stop_reason.type:
                case "requires_action":
                    for event_id in stop_reason.event_ids:
                        client.beta.sessions.events.send(
                            session.id,
                            events=[
                                {
                                    "type": "user.tool_confirmation",
                                    "tool_use_id": event_id,
                                    "result": "allow",
                                },
                            ],
                        )
                case "end_turn":
                    break
```

Use it only in a session that has no custom tools and doesn't run in a self-hosted sandbox. Because it reacts only to the idle event, it also doesn't suit sessions with open workflow runs or async tools, where a call can wait while the session stays `running`.